**Q: We set up our Claude Platform MCP tunnel a while ago and haven't touched its secrets since. Which ones need rotating, and how should we be storing them?**

Two credentials need rotation: the server certificate and the tunnel token. For MCP tunnels on Claude Platform, a research preview feature, rotate both on a regular schedule. If you ever suspect compromise, rotate immediately instead of waiting for the next scheduled date.

Storage matters as well. Private keys and tunnel tokens should be protected at rest, and the way to do that is to apply the secrets-management practices that your organization already uses. In short, put the certificate and token on a rotation calendar, and bring the private keys and tokens under the same handling as your other secrets.